Two or more prior sessions must be in the history before a student using the law-student plugin of Anthropic's claude-for-legal repository sees how the latest practice compares with earlier sessions on that subject. The other report items carry no such condition: a score written X/N plus a percentage, the misses tagged by subtopic, that session's weak subtopics, and the study plan's next recommendation. Together they make up the end-of-session report of the `session` skill.